**Q: Do I have to install Claude Code separately and tell the TypeScript Agent SDK where it is?**

Usually not. The SDK bundles a native Claude Code binary for your platform as an optional dependency, and the `pathToClaudeCodeExecutable` option is auto-resolved from it by default.

In a normal install, you set the option only if optional dependencies were skipped or your platform isn't in the supported set. When a package manager skips optional dependencies, the SDK throws `Native CLI binary for <platform>-<arch> not found`. Point the option at a separately installed `claude` binary:

```typescript
options: { pathToClaudeCodeExecutable: "/path/to/claude" }
```

A single-file executable built with `bun build --compile` hits the same error. In that case, embed the platform binary as a file asset, extract it with `extractFromBunfs()`, and pass the returned path to this option.